**Q: Could big sessions die just because the old server chart has less memory? We're redeploying an earlier self-hosted Claude Managed Agents release on Kubernetes and never touched memory settings.**

They could. The old chart limits the server to 4 GiB, and under that limit a session with a thread larger than 512 MiB ends permanently. Before redeploying, open the old server values file and set `server.resources.limits.memory` to the limit that you run today. Since you never changed it, yours is `6Gi`:

```yaml
server:
  resources:
    limits:
      memory: 6Gi
```

Anyone who did change the limit should enter their current value instead.